**Finding ready-made starting points for Claude Code hooks**

A plugin author who wants a Claude Code hook to validate file writes for security, enforce tests, load project context, log notifications, monitor MCP tools, verify builds, confirm permissions or check code quality can begin from an existing example. Anthropic collects such examples, described as common and proven, in a reference called "Common Hook Patterns". It is stored at references/patterns.md inside the hook-development skill, one of the skills of the plugin-dev plugin, also known as the Plugin Development Toolkit, in the anthropics/claude-plugins-official repository on GitHub.